**Q: Didn't HCLTech's CEO argue that being both a services firm and a software maker gives the company an edge with AI agents?**

He did. C Vijayakumar, CEO and Managing Director at HCLTech, was quoted in Anthropic's October 21, 2026 partnership announcement: "Few technology companies combine the scale of a global systems integrator with the product depth of an ISV." ISV stands for independent software vendor. He said that combination gives HCLTech "a rare advantage to securely engineer and deploy Agentic AI at scale and deliver the business outcomes that matter most to our clients." He added that the partnership with Anthropic further strengthens HCLTech's capabilities to do so.